A nursing student who also takes a fiction elective faces a crowded fortnight: a pharmacology exam, messy lecture notes, an email to a professor and a stalled short story. She has been handling each with a different tool.

Claude for Education, through her university-sponsored account, can help with all of it. As a study aid, Claude creates practice questions, study guides and flashcards, explains complex concepts in simpler terms, and gives step-by-step explanations for problem-solving. For productivity, it summarizes notes, builds to-do lists and study schedules, drafts emails to professors or classmates, and generates presentation outlines. For creative work, it brainstorms project ideas, helps develop characters or storylines, gives feedback on creative writing, and generates metaphors or analogies for concepts.

Her university's academic integrity policies apply throughout, and Claude should not complete assignments that she is expected to do independently.